# The pass-through principle in the SDK computer toolset

Pixels cross the computer toolset in two directions: images travel from the desktop to Claude, and points travel from Claude to the desktop. In the beta computer toolset class of the Python and TypeScript SDKs, `BetaAbstractComputerToolset20260801`, the SDK transforms neither. The work falls to the driver, the subclass a developer supplies to operate the desktop.

**Images.** The SDK does not open a screenshot or a `zoom` image, and it does not resize one. If an image exceeds the limits of the model in use, the Claude API rejects it and the run is over. The driver therefore scales both kinds of image before returning them. The limit can also tighten as a run goes on. Images accumulate, and once a request holds more than 20, the API holds each of them to a stricter limit.

**Points.** With a supported model such as `claude-opus-5-6`, every `coordinate`, every `start_coordinate` and both corners of a `zoom` `region` are pixel positions in the full screenshot that the driver returned. They arrive at the driver's methods exactly as sent. A `zoom` does not shift this frame of reference: points that follow a zoom still refer to the full screenshot.

**Validation.** Since points pass through unchanged, the driver tests them against its screenshot size before scaling them to the display. In Python:

```python
from anthropic.tools import ToolError

SCREENSHOT_SIZE = (1280, 720)

def check(x: int, y: int) -> None:
    width, height = SCREENSHOT_SIZE
    if not (0 <= x < width and 0 <= y < height):
        raise ToolError(f"[{x}, {y}] is outside the {width}x{height} screenshot")
```

Refusal is the correct response. Pulling the point back into range would produce a click at a location Claude did not choose, whereas a `ToolError` message is something Claude reads and can answer with a corrected call.